**Q: How do I say "pick at least one, at most two" on a multi-choice MCP elicitation field?**

Add `minItems` and `maxItems`. In the Model Context Protocol (MCP) schema, version 2026-07-28, both multi-select enum schemas for `elicitation/create` forms accept them: `TitledMultiSelectEnumSchema` (options with display titles) and `UntitledMultiSelectEnumSchema` (options without). `minItems` is the minimum number of items to select, and `maxItems` is the maximum.

```json
{
  "type": "array",
  "minItems": 1,
  "maxItems": 2,
  "items": { "type": "string", "enum": ["Red", "Green", "Blue"] }
}
```

Both numbers are optional, so you can set one bound, both, or neither. The two single-select enum schemas don't define these properties.